Millions of records queried in seconds, and AI analysis applied to every row rather than the handful that a conversation can hold: these are the claims made in the Claude marketplace listing for one data plugin. They apply once a user has connected business tools, uploaded files or sent data through the bulk ingest API. The plugin making these claims for Claude's work is Rippit.